**Recording MCP evaluation questions and answers**

Questions written to test a Model Context Protocol (MCP) server are stored with their answers in XML. Each question goes in a `question` element and its answer in an `answer` element. The two sit together inside a `qa_pair`, and all the pairs are wrapped in one `evaluation` root element. In outline, with the text omitted:

```xml
<evaluation>
  <qa_pair>
    <question>...</question>
    <answer>...</answer>
  </qa_pair>
</evaluation>
```

This is the output format for Phase 4 of mcp-builder, Anthropic's skill in the anthropics/skills GitHub repository.